Alarms go off at a ski resort's lift-pass system, and the engineer's hand is already on the command that would kill every container linking Claude to the company's servers. Running it now would be a mistake. In the compromise response for a Claude Enterprise MCP tunnel, the order is fixed. An Owner (Owner or Primary Owner) archives the tunnel first, and the engineer stops the tunnel stack, meaning the software the resort runs in its cluster or on its host, as soon as that is done and not before.

The reason is who remains connected. If the resort's legitimate stack goes down while the tunnel is still live, an attacker's tunnel client could be the only one connected. While waiting for the Owner's message, the engineer saves the logs, spending 1 minute at most. The stop commands cut open calls.